**Side by side: the same weather agent set up in Java and in Go**

A team that ships both a Java service and a Go service wants one configuration for its beta tool runner: Claude Opus 5.6, a 1024-token output limit, one weather tool and at most ten iterations. The two SDKs place these settings differently.

Java uses nested builders. `toolRunner(...)` accepts `ToolRunnerCreateParams` and returns a `BetaToolRunner`. The tool belongs to the initial request and is added with `.addTool(...)`.

```java
BetaToolRunner runner = client.beta()
    .messages()
    .toolRunner(ToolRunnerCreateParams.builder()
        .initialMessageParams(MessageCreateParams.builder()
            .model(Model.CLAUDE_OPUS_5_6)
            .maxTokens(1024)
            .addUserMessage("How windy is Chicago right now?")
            .addTool(getWeather)
            .build())
        .maxIterations(10L)
        .build());
```

Go uses struct literals, and the tools travel separately as the first argument to `NewToolRunner`.

```go
runner := client.Beta.Messages.NewToolRunner(
	[]anthropic.BetaTool{getWeather},
	anthropic.BetaToolRunnerParams{
		BetaMessageNewParams: anthropic.BetaMessageNewParams{
			Model:     anthropic.ModelClaudeOpus5_6,
			MaxTokens: 1024,
			Messages: []anthropic.BetaMessageParam{
				anthropic.NewBetaUserMessage(anthropic.NewBetaTextBlock(
					"How windy is Chicago right now?",
				)),
			},
		},
		MaxIterations: 10,
	},
)
```

| Setting | Java | Go |
|---|---|---|
| Outer parameter type | `ToolRunnerCreateParams` | `anthropic.BetaToolRunnerParams` |
| Request parameters | `.initialMessageParams(...)` with `MessageCreateParams` | `BetaMessageNewParams` |
| Tools | `.addTool(...)` | `[]anthropic.BetaTool` argument |
| User message | `.addUserMessage(...)` | `anthropic.NewBetaUserMessage(anthropic.NewBetaTextBlock(...))` |
| Iteration bound | `.maxIterations(10L)` | `MaxIterations: 10` |
| Access after creation | `runner.params()` | `runner.Params` |

The last row matters once the loop is running. Java reads the current parameters through a method, while Go exposes a public field. Should the team add more languages, PHP reads them with `$runner->getParams()` and Ruby changes them in place with `runner.params.update(...)`.